**Three triggers for a WAG token request**

WAG (workload authorization grants, beta) leaves access token management in Claude Managed Agents to Anthropic. Three situations prompt a request to the MCP server's authorization server for a `wag` credential. The first is the initial call that needs a token. The second is a token nearing expiry. The third is a 401 response from the server. In the last two cases Anthropic requests a new token to replace the earlier one.